Two weeks separated the notice from the change: the announcement came on October 15, 2026, and the effective date was October 29, 2026. What Anthropic announced and then carried out was taking Claude Haiku 4.5 out of the model selector for Free, Pro, and Max users of chat, Claude Cowork, and Claude Design, with Claude Haiku 5.5 as its replacement.